An outreach worker, Jamal, has a career fair coming up and nothing to hand out. His program's details sit in an internal planning workbook built with Claude, which no 19-year-old would read, and employers keep phoning with the same questions.

Continuing that conversation, he can ask Claude to create external-facing materials from the program toolkit, for recruiting participants and engaging stakeholders. One is a one-page program overview for potential participants that explains what the program offers, eligibility, benefits and how to apply; he can ask that it be visually appealing and accessible for young adults. Another is an FAQ document that answers common questions from participants, employers and funders about program structure, expectations, costs and outcomes. Jamal begins with "Using the program design toolkit, create external-facing materials" and then lists both items with their audiences.